Fitting Codacy to a specific project means finding out which stack the project uses, turning on the right tools and patterns, running analysis, and lowering the amount of noise, for example by switching off irrelevant or noisy patterns. For Claude Code users, the Codacy plugin assigns this tailoring work to the skill named `configure-codacy`.